After asking Claude to compare three URLs, a developer may want to know how many retrievals the Messages API request actually made with the web fetch tool. The response reports the total in its `usage` field, so nothing has to be tallied by hand. Open the `server_tool_use` object there and read `web_fetch_requests`. A request that made three fetches would include this (other usage fields omitted):

```json
{
  "usage": {
    "server_tool_use": {
      "web_fetch_requests": 3
    }
  }
}
```